If a Claude Desktop configuration for a third-party (3P) deployment stopped loading after the update of 2026-08-17, a username and password inside a URL was one documented cause. Version 1.32352.0 made managed-config URL settings refuse values shaped like `https://user:password@host…`, and it marked the change as breaking. Taking the credentials out of the URL let the configuration load again. For authentication, administrators were directed to `bootstrapHeaders` and `bootstrapHeadersHelper`, which became available only from 1.32885.1.